A board game shop wants a one-paragraph rules summary for every title on its shelves. The developer's PHP script sends one game to Claude, waits, saves the answer and moves on, and she would rather hand over the whole list at once and collect the answers afterwards.

The Message Batches API does this. In the Claude PHP SDK the work takes three calls on `$client->messages->batches`: `create()` submits the requests, `retrieve()` is polled until `processingStatus` is `'ended'`, and `resultsStream()` yields the results.

```php
$batch = $client->messages->batches->create(requests: $requests);

while ($client->messages->batches->retrieve($batch->id)->processingStatus !== 'ended') {
    sleep(30);
}

foreach ($client->messages->batches->resultsStream($batch->id) as $entry) {
    if ($entry->result->type === 'succeeded') {
        $summaries[$entry->customID] = $entry->result->message;
    }
}
```

Each item in `$requests` holds a `customID` and a `params` array. Results arrive in any order, which is why the loop files them under `$entry->customID`.